The Intralinks DealCentre AI MCP server, listed on the Claude marketplace, gives Claude two basic ways into a user's deals on the Intralinks DealCentre AI platform. At the level of deals, Claude can list deal records and inspect them. Inside a deal's data room, Claude can browse the folder structure and also search it.